The maintenance depot of a regional bus operator keeps its parts database on a Linux machine, while head office runs its scheduling tools on Kubernetes. A developer wants employees to reach both from Claude and assumes that only the cluster can host the link.

MCP tunnels in Claude Enterprise can be deployed in either setting. The Helm setup deploys on Kubernetes, so it suits head office. The Docker Compose setup deploys on a Linux host, so it suits the depot, which needs no cluster. Each setup includes testing a tool call, so the developer checks both installs the same way.

The organization needs access to MCP tunnels first, which it requests from its Anthropic account team. Access to the research preview doesn't carry over.